Seeing a blanket grant on a Claude Enterprise custom role does not establish that the role has model access or admin-panel rights. Model access and the `permission_`-prefixed admin-panel permissions fall outside such a grant, and so does `inference_hooks_inspection`: look for a row naming it in the output of the Admin API's `GET /v1/organizations/rbac_roles/{rbac_role_id}/permissions`. The blanket grants in question are the `organization` permissions with action `capability_access_all` or `capability_access_all_ga`.